**Q: What output formats does `claude -p` have?**

Three, chosen with Claude Code's `--output-format` flag:

- `text` is the default and prints plain text.
- `json` returns structured JSON holding the result, the session ID and metadata. Claude's text answer is in the `result` field.
- `stream-json` emits newline-delimited JSON for real-time streaming.

This command returns a project summary as JSON with session metadata:

```bash
claude -p "Summarize this project" --output-format json
```

Omit the flag when plain text is enough. Pick `json` when a script needs the session ID or other metadata, and `stream-json` when a program should process events as they happen. With `json`, check the `is_error` field before using `result`, so that an error isn't mistaken for an answer.